**Q: What makes the regulatory-legal policy-redraft skill suspect a rule isn't in force?**

A: Three red flags, borrowed from the rule-status check used by `policy-diff`, the gap-analysis skill in the same plugin of Anthropic's claude-for-legal repository. The `/regulatory-legal:policy-redraft` skill treats a rule as possibly not in force when its applicability or compliance date passed more than 30 days ago with no confirmation that it wasn't delayed, when the rule is more than 12 months old, or when it is a politically contentious final rule. The skill's reasoning on the last flag is that major rulemakings are frequently challenged. A flag prompts a status check; it doesn't by itself mean the rule is dead.